A records coordinator at a publishing house is halfway through a long Claude Desktop session reorganizing manuscripts when the work is interrupted. She hadn't restarted the app. Minutes earlier, an administrator had locked that directory against edits, assuming nothing would happen until people relaunched.

The house manages Claude Desktop 3P with the Enterprise Admin Console, where Anthropic hosts the organization's settings. Removing a workspace folder there, or making it read-only, starts to apply before the relaunch and can interrupt running sessions. Some changes to the allowed and blocked plugin MCP servers also start to apply before the relaunch.

A running app checks for changes about every 10 minutes by default and after the device wakes, so the administrator should warn people who work in a folder before removing it or making it read-only.